**What happens in the Kotlin MCP client if Claude still wants tools when the turn limit runs out?**

Those tools are not executed. The Kotlin MCP client tutorial (protocol version 2025-11-25, model `claude-haiku-5-5`) caps its tool loop at `MAX_TOOL_TURNS`, which is 10. Once the cap is hit, the query function `processQuery` makes one last pass over the final response:

```kotlin
var wantsTools = false
response.content().forEach { block ->
    when {
        block.isText() -> finalText.add(block.text().get().text())
        block.isToolUse() -> wantsTools = true
    }
}
if (wantsTools) finalText.add("[Stopped after $MAX_TOOL_TURNS tool-use turns]")

return finalText.joinToString("\n")
```

Any text in that response is kept in `finalText`, the list of output strings. If the response also requested tools, the stop notice is appended so the user can see they were skipped. Without such a request, no notice appears.